Joining a session from a macOS Zoom Video SDK app depends on some groundwork. Values for `sessionName`, `userName` and the role type have to be settled first, a backend has to generate the session's JWT (JSON Web Token), and the SDK Key and Secret belong on the server side. These requirements make up step 2, Confirm Required Credentials, of the Video SDK macOS 5-Minute Preflight Runbook in the Zoom plugin for Claude.